An endpoint management team rolls out all software on its own schedule, and the team lead notices Claude Desktop installing new versions before they have packaged them. In Claude for Government, **Block automatic updates** on the admin portal's **Config** page stops Claude Desktop from downloading and installing updates automatically. It is off by default, so updates arrive on their own until an administrator turns it on. The setting applies to Claude Desktop on macOS and Windows.

It fits this team because they deliver new versions themselves. It should be turned on only if the organization distributes Claude Desktop updates itself, since the app no longer fetches them once the setting is on. An agency with no such distribution process leaves it off.